**Which headers does the Managed Agents "delete session resource" call accept? I'm writing a thin HTTP wrapper and want to expose the right options.**

Apart from authentication, the beta Delete Session Resource endpoint of the Claude API (`DELETE /v1/sessions/{session_id}/resources/{resource_id}`) lists three headers, each marked optional:

- `anthropic-version`, a string.
- `anthropic-beta`, an array of AnthropicBeta values.
- `anthropic-workspace-id`, a string.

Type `anthropic-beta` as a list in your wrapper, since it's the only one of the three defined as an array. Anthropic's curl examples send `anthropic-version: 2026-10-21` and `anthropic-beta: managed-agents-2026-04-01` on every platform. The workspace header appears in the Claude Platform on AWS example, as `anthropic-workspace-id: $ANTHROPIC_AWS_WORKSPACE_ID`.